After a week of tuning a travel-itinerary planner built on the Claude API, a developer drafts a note for her manager. Its headline is the fastest setup, which costs more per task. Several changes that added no spend are folded into that one number.

This is the pitfall called leading with the paid lever, where a lever is any change that can cut latency. Showing a faster, dearer configuration alone hides what the other changes did, so the manager cannot tell what the added money buys.

Her note should open with two results side by side: the best at no more than today's cost, and the best within the cost limit. Each lists seconds, quality, cost per task and the number of runs behind it. The first shows the gain with no money added, and the gap between the two is what the extra dollars purchase.